# Why a Claude API agent needs a loop

In Claude API tool use, a request carries a `tools` array, and Claude asks for a tool by returning `stop_reason: "tool_use"` together with a `tool_use` content block. The application runs the tool and sends back a `tool_result` block. A program that performs this exchange exactly once covers only tasks that need a single call, and real tasks often need more. A calendar agent, for instance, might have Claude create one event, read the confirmation that comes back, and then create a second event. Single-call code stops partway through such a task.

The remedy is the agentic loop. In the Anthropic Python SDK, written by hand, it is a `while response.stop_reason == "tool_use":` statement. The body executes whatever tools were requested, hands the results back, and calls `client.messages.create` again to get a new `response`. As soon as the `stop_reason` of a response is something other than `"tool_use"`, the condition fails and the loop is finished.

How many passes happen depends on how Claude divides the task. The same loop may run once for one request and several times for another. Since `stop_reason` controls the repetition, the program never has to predict the number of tool calls.

The loop also changes how conversation history is handled. A single-turn program can write out its `messages` array by hand for each request. A looping program holds one running `messages` list and appends to it on every pass, so that each new request contains everything that came before it.

Once the loop has exited, the answer for the user is in the last response. Scan that response for its text block:

```python
final_text = next(block for block in response.content if block.type == "text")
print(final_text.text)
```